**How many questions per turn in the legal-builder-hub cold-start interview?**

At most 2-3, and subparts count. The cold-start-interview skill in the `legal-builder-hub` plugin defines the limit in terms of answerable prompts, so a single question with 5 subparts counts as 5 questions and would exceed it. The skill gives Claude a practical test: can the user answer without scrolling? When the questions don't fit on one screen, there are too many. It also tells Claude to prefer structured tap-through questions where possible, since these require neither scrolling nor typing.